**`HandleCommand`: ping/pong on the Zoom Video SDK command channel**

`HandleCommand` is the private method of the sample delegate in the Zoom plugin's Linux Video SDK command-channel example. It implements a ping/pong exchange with JSON-formatted commands. The method searches the incoming string for `"type":"ping"` using `std::string::find`, and on a match it answers with `{"type":"pong"}`. The reply goes through `SendToUser` on the example's `CommandHandler` helper, so only the original sender receives it.

```cpp
void HandleCommand(IZoomVideoSDKUser* sender, const std::string& cmd) {
    // Parse JSON commands
    if (cmd.find("\"type\":\"ping\"") != std::string::npos) {
        m_cmdHandler->SendToUser(sender, "{\"type\":\"pong\"}");
    }
}
```